**`claude --continue` and `claude --resume` with Code Mode**

`claude --continue` and `claude --resume` reopen a Code Mode session only while `CLAUDE_CODE_EXPERIMENTAL_CODE_MODE` is set to `1`. Code Mode is Claude Code's experimental feature in which Claude makes tool calls from JavaScript. With Code Mode off, Claude Code refuses to resume such a session. On macOS, Linux, or WSL, you can set the variable on the command line:

```bash
CLAUDE_CODE_EXPERIMENTAL_CODE_MODE=1 claude --continue
```

The variable doesn't convert older work. A session that you started without Code Mode resumes without it, even when the variable is set.